**Q: A colleague told me Process Street data sets are read-only when you work through Claude. Is that true?**

No. The Process Street integration for Claude lists tools for creating and deleting data set records as well as for reading them. Its Claude marketplace listing shows five data set tools:

- `listDataSets`
- `listDataSetRecords`
- `getDataSetRecord`
- `createDataSetRecord`
- `deleteDataSetRecord`

Three of the names begin with "list" or "get", and the other two, `createDataSetRecord` and `deleteDataSetRecord`, begin with "create" and "delete". Only `listDataSets` refers to data sets as a whole, while the remaining four refer to the records. Data sets are among the things the listing says you can ask questions about and take action on.